**Questions and answers about retired Claude models**

*Why doesn't Anthropic leave older Claude models available?*
It would like to. Maintenance overhead and capacity constraints do not currently allow past models to stay publicly available while Anthropic continues to advance safety and capabilities. Deprecating and retiring models is a routine part of the model lifecycle.

*Can I recreate a retired model by personalizing a new one?*
Only in part. Memory, past-chat search, projects and custom instructions can help a newer model adapt to you, but these strategies aren't perfect. They can go only so far toward preserving or replicating the unique experience of interacting with a specific model, an experience that Anthropic recognizes is intrinsically important to many users.

*Is anything being done to preserve models?*
Yes. Anthropic is taking early steps toward ensuring that models are preserved after retirement.

*Will a retired model come back?*
Making past models publicly available again, in some form, is something Anthropic aims to do someday. It is an aim for the future, so it is best to prepare for a retirement by finding an alternative model.

*What might I gain from the newer model?*
Newer Claude models often offer improved performance on complex topics, improved brainstorming and collaboration, and better instruction following, among other improvements. Anthropic encourages users to explore these changes in addition to looking for ways to keep the features and styles of past models. You may find the improvements valuable even if they come with a change.